**Design note: what stays under your control with Claude Tag routines**

Meeting prep and weekly recap routines in Claude Tag work from personal material: your calendar, email and documents. A routine is a recurring post that Claude keeps making after one instruction from you. The following limits describe what Claude does by itself and what waits for you.

*Visibility.* A direct message (DM) with Claude is readable only by you, so prep notes and recaps posted there reach no one else by being posted.

*Outgoing messages.* Claude sends nothing for you while running these routines in the DM. A Friday recap is a draft note, and any forwarding is your action.

*Calendar changes.* Reading the calendar and changing it are separate matters. With your calendar connector on your Claude account, Claude can block time by creating an event, but only in response to your request. A Monday post may list a deadline due on Wednesday, and no event exists until you reply asking for one.

*Channels.* When routines run in a channel of your own instead of the DM, three safeguards apply to your calendar, email and documents. Claude asks your permission to use them, accesses them as you, and shows a preview of what it will post before anything appears in the channel.

*The routines themselves.* Ask, and Claude lists the routines you set up in the DM. You alter one by describing the change you want, and you end one by naming it.